A second-year associate on an acquisition has several hundred documents from the target company to get through. The partner wants a grid showing where every entry came from, plus a list of problems sorted the way the firm likes.

The `corporate-legal` plugin in Anthropic's Claude for Legal has an agent for each request. Tabular Diligence Review works over the data room and produces one row per document, with every cell cited:

```
/corporate-legal:tabular-review
```

Issue Extractor reads documents in the VDR (virtual data room) and pulls out issues according to house categories and materiality thresholds:

```
/corporate-legal:diligence-issue-extraction
```

The cell-level citations give the associate something to check each entry against. Both results remain drafts for attorney review; the plugins speed up that review and do not replace it.